**Two traps in a download-everything loop**

Looping over every file of a session and saving each by name goes wrong in two ways on a self-hosted Claude Managed Agents server. The list from the preview Files API mixes in the client's uploads, for which no download is allowed. Names are also not unique, so two outputs can compete for one local path. In the Python SDK, test `file.downloadable` first, then write each output to a path based on `file.id`.